With only Friday afternoons free for her side project, Amara cannot convert a whole email assistant to a new design at once. She would like to try a persistent package view first and leave her labeling and archiving code alone. The project is a fork of the email agent demo in the anthropics/claude-agent-sdk-demos repository.

The demo's UI State and Components Specification allows that pace. UI state, the structured data stored in the database and rendered by React components, is opt-in: it is optional and only used when explicitly accessed. Existing implementations can therefore adopt it gradually, migrating one feature at a time. Amara adds `uiState.get` and `uiState.set` calls to the one listener that handles shipping mail and writes a component for that state. Her other listeners never touch `uiState`, so they do not use UI state until she chooses to migrate them.